**Lab exercise: convert, trace and extend a Claude API request in Java**

Start from a working non-beta request in the Anthropic Java SDK (Java 8 or later), with a client from `AnthropicOkHttpClient.fromEnv()`.

**Task 1.** Enable context editing, which is a beta feature.

*Solution.* Replace the import `com.anthropic.models.messages.MessageCreateParams` with `com.anthropic.models.beta.messages.MessageCreateParams`. The class names match, but only the second is meant for beta calls. Import `com.anthropic.models.beta.AnthropicBeta` and `com.anthropic.models.beta.messages.BetaMessage`, then send:

```java
AnthropicClient client = AnthropicOkHttpClient.fromEnv();

BetaMessage message = client.beta().messages().create(
    MessageCreateParams.builder()
        .model(Model.CLAUDE_OPUS_5_6)
        .maxTokens(1024L)
        .addBeta(AnthropicBeta.CONTEXT_MANAGEMENT_2025_06_27)
        .addUserMessage("Hello, Claude")
        .build());
```

The variable's type changes along with the call, since the beta method returns a `BetaMessage`.

**Task 2.** Make the SDK's requests visible as trace data.

*Solution.* Have the application register an OpenTelemetry tracer provider. With one registered, the SDK emits a span (a unit of trace data) for every request that it sends, and the spans can go to your observability platform.

**Task 3.** Name the method you would use for each piece of data that the SDK has no typed support for.

| Undocumented or not yet supported item | Method |
| --- | --- |
| Request header | `putAdditionalHeader` |
| Query parameter | `putAdditionalQueryParam` |
| Request body property | `putAdditionalBodyProperty` |
| Response property | `_additionalProperties()` |

**Check your work.** Task 1 is complete when the call goes through `client.beta()`, the builder includes `.addBeta(AnthropicBeta.CONTEXT_MANAGEMENT_2025_06_27)`, and the params import contains `beta` in its package name.